Sofia handles product marketing for a finance tool, and she is drafting the text that people will read on the public listing for her team's Claude add-on. She asks the developer where that copy should go.

It goes in the plugin's `README.md`. Anthropic's directory shows a Claude plugin's README as the listing's description, so the file in the plugin folder is the copy that Sofia should edit. It should say what the plugin does, how to use it, and what data it sends, in at least 40 words outside code blocks.

```markdown
# Expense Reports

File, track, and approve expense reports from a conversation with Claude.

## Use it

Attach a receipt and ask Claude to file it. Claude replies with the report number.

## Data

The plugin sends receipt details and report fields to your Example Corp
account through mcp.example.com. It stores nothing itself.
```

Sofia swaps in her own product's details under each heading.